**Q: How do I get the code for Anthropic's Email Agent Demo onto my laptop and pull in its packages?**

Clone Anthropic's `sdk-demos` repository, change into the `email-agent` folder, and install the dependencies from there:

```bash
git clone https://github.com/anthropics/sdk-demos.git
cd sdk-demos/email-agent
bun install
```

If you work with Node.js 18+ instead of the Bun runtime, replace the last command with `npm install`. These commands cover the first two installation steps only; creating the `.env` file, filling in your credentials and starting the app come afterwards. Your laptop is the right place for it, since this demonstration email client, built on Claude and the Claude Code SDK, is intended for local development only and should not be deployed to production.